Procurement at a ferry operator has already signed a cloud contract, and it wants the crew-rostering agents to draw on that contract instead of a separate vendor account. The agents run on a self-hosted Claude Managed Agents server, which has sent every model call to the Claude API so far.

One setting decides where those calls go: `inference.provider` in the server's settings file. Left alone, its value is `anthropic`, so calls reach the Claude API and the server authenticates with `ANTHROPIC_API_KEY`. Four other values redirect the traffic:

| Value | Destination |
| --- | --- |
| `bedrock` | Amazon Bedrock |
| `vertex` | Claude Models on Google Cloud (Google managed) |
| `foundry` | Microsoft Foundry |
| `gateway` | A model gateway that you run |

The ferry team picks the row that matches its contract and supplies that provider's credential.